**Q: The agent I built in the Agent SDK workshop answers in paragraphs, but I want another program to parse the result. Where should I look in the repo?**

Open `extend/structured-output.md` in the `anthropics/agent-sdk-workshop` repository. That recipe covers getting machine-readable JSON output instead of prose, which is what a program that parses the result needs. Take care to pick the right recipe, because two of them involve JSON. The structured output recipe is about the format of what comes out, while `extend/connect-a-real-api.md` is about swapping mock JSON for a real API call. Both apply patterns from the workshop's guided demo and breakouts.